**Install to entire organization**

**Install to entire organization** is the Slack option that installs the Claude app for Claude Tag across a Slack Enterprise Grid. A Slack Org Owner or Org Admin reaches it on the Claude for Slack listing at claude.com/claude-for-slack by selecting **Add to Slack > Install to entire organization**. Slack offers the option only when the install starts from inside a workspace, so the admin signs in to one of the Grid's workspaces and not to the Slack organization admin dashboard.